Developers on Sofia's team see the same model twice in the menu, and half of them forget to pick the larger-context copy before opening the monorepo.

In Claude Desktop on third-party (3P), the second entry comes from `supports1m: true` in `inferenceModels`, the picker's model list. Adding `prefer1m: true` shows the model as one entry, and new conversations with it use the 1M context window:

```json
{
  "inferenceModels": [
    {
      "name": "us.anthropic.claude-opus-4-6-v1",
      "supports1m": true,
      "prefer1m": true
    }
  ]
}
```

To do this for every entry that sets `supports1m`, Sofia can set `modelPrefer1mContext` to `true`. When model discovery fills the picker from a gateway, that key applies to every model the gateway marks as supporting 1M. `supports1m` belongs only on models for which the deployment accepts 1M-token requests; otherwise those requests fail at the provider.